**Q: Is there a minimum Claude Code version for PR Steward on self-hosted runners? Ours haven't been updated in a while.**

Yes, the self-hosted runners need Claude Code 2.1.317 or newer. If they don't meet that version, PR Steward doesn't start on the GitHub pull request and posts this comment:

```text
PR Steward hasn't started: the self-hosted runners it would run on need Claude Code 2.1.317 or newer
```

Ask whoever runs your self-hosted environment to update its runners. Once the runners are updated, comment `@claude steward` on the pull request to start PR Steward there.